A platform engineer at a logistics company has been asked to build an internal dashboard for managing the keys that teams use to call Claude. Before sketching screens, she wants to know which actions the Claude API offers for an organization's keys.

The organization API key endpoints all live under `/v1/organizations/api_keys` and cover six operations: list, retrieve, update, enable, disable and revoke.

```
GET  /v1/organizations/api_keys
GET  /v1/organizations/api_keys/{api_key_id}
POST /v1/organizations/api_keys/{api_key_id}
POST /v1/organizations/api_keys/{api_key_id}/enable
POST /v1/organizations/api_keys/{api_key_id}/disable
POST /v1/organizations/api_keys/{api_key_id}/revoke
```

In order, these list keys, retrieve one key, update one key, turn a disabled key back on, turn a key off until it is enabled again, and turn a key off for good. Listing uses the collection path; the other five name a key through `{api_key_id}`. Her dashboard can map one control to each of the six calls.